To see the kind of report that the Claude Agent SDK chief of staff agent example produces, readers can look at a sample analysis of whether the fictional startup TechStart Inc should hire 3 senior engineers. That document estimates the effect on the budget, weighs other ways of staffing, lists risks and closes by recommending a course of action. Its numbers are illustrative sample data and describe no real business. The anthropics/claude-cookbooks repository keeps it at `claude_agent_sdk/chief_of_staff_agent/output_reports/hiring_decision.md`.